Before a holding company's cleanup job deactivates old keys, its author wants one safety check. The company owns a bakery-ordering app and a florist app, each with its own organization on Claude Platform, and a mixed-up environment variable could point the job at the wrong one.

The Admin API answers "whose credential is this?" at `/v1/organizations/me`, which returns the organization that the calling credential belongs to. With the Python SDK:

```python
import anthropic

client = anthropic.Anthropic()

organization = client.organization.retrieve()

print(f"id: {organization.id}")
print(f"name: {organization.name}")
```

The response is JSON with three fields:

```json
{
  "id": "12345678-1234-5678-1234-567812345678",
  "type": "organization",
  "name": "Organization Name"
}
```

The job can compare `organization.id` with the ID it expects and stop on a mismatch. The endpoint serves both Claude Console and Claude Enterprise organizations.